**The three SMART scope types: `patient/`, `user/`, `system/`**

`patient/`, `user/` and `system/` are the three scope types in SMART on FHIR, the OAuth 2.0-based authorization framework for FHIR APIs. The fhir-developer skill in Anthropic's Claude for Healthcare plugin pairs each with a use case and a required context. A `patient/` scope serves patient-facing apps and needs a `patient` launch context. A `user/` scope serves provider-facing apps and depends on the user's access permissions. A `system/` scope serves backend services and depends on a pre-configured policy.